An engineer at a freight-quoting company sells the same product to customers on several clouds. She has started a lookup table with one row per provider, assuming that each one spells the Claude model's name differently.

For Claude Opus 4.6, most of those rows would be identical. The model ID, the string that selects the model in a request, is the same on five platforms:

| Platform | Model ID |
| :--- | :--- |
| Claude API | `claude-opus-4-6` |
| Microsoft Foundry | `claude-opus-4-6` |
| Claude Platform on AWS | `claude-opus-4-6` |
| Claude Models on Google Cloud (Google managed) | `claude-opus-4-6` |
| Claude Models on Google Cloud (Anthropic managed) | `claude-opus-4-6` |

She can make `claude-opus-4-6` the default value and drop those per-provider entries. The one override worth keeping is Amazon Bedrock's `bedrock-runtime` endpoint, where Claude Opus 4.6 is named `global.anthropic.claude-opus-4-6-v1`.